**Getting long output past the token maximum in Claude Code**

Large outputs can run into the maximum number of output tokens a Claude Code request allows. Splitting the work prevents that: ask Claude to produce a single file, or a single section, in each reply. If a reply has already been truncated, whatever Claude wrote up to that point is kept in the conversation. In an interactive session, you ask for the remainder by replying `continue`.